In a law office's Slack, every mention of Claude in one channel returns a notice that it can't check for guests because `users:read` is missing. Kenji, the Slack workspace admin, wants to restore answers there and confirm that his fix took effect.

This Claude Tag error arises when the guest setting is **Restrict** or **Channel only** and the installed Claude Slack app predates the `users:read` permission. Kenji re-approves the app from Claude for Slack at `claude.com/claude-for-slack`. He leaves the current app in place and doesn't uninstall it, because the re-approval installs over the existing app. To verify, he goes to the affected channel and mentions `@Claude`. If the fix worked, Claude replies to the mention instead of posting the permission message.